**`new UserMessageParam("Hello, Claude")` and the initializer form in C# v13 (Claude API)**

`UserMessageParam` builds a user message in v13 of the C# `Anthropic` package (API version `2026-10-21`), and it can be written in two ways:

```csharp
Messages = [new UserMessageParam { Content = "Hello, Claude" }],

Messages = [new UserMessageParam("Hello, Claude")],
```

Neither form sets `Role`. The class fits in `Messages` because each role's class converts implicitly to the `MessageParam` union. The v12 `Role` enums in `Anthropic.Models.Messages` and `Anthropic.Models.Beta.Messages` have been removed, so `Role = Role.User` has to be deleted.